Everything compiles and every tool responds, yet Omar, who maintains a museum's collection software, still can't say whether an AI model could answer a curator's hard question with it.

Phase 4, Create Evaluations, of the mcp-builder skill targets that gap. The skill, in Anthropic's anthropics/skills GitHub repository, guides the creation of MCP (Model Context Protocol) servers, which connect LLMs to external services through tools. Evaluations come after implementation and test whether LLMs can effectively use the server to answer realistic, complex questions. The process has four steps:

1. Tool inspection: list the available tools and understand their capabilities.
2. Content exploration: explore the available data with read-only operations.
3. Question generation: create 10 complex, realistic questions.
4. Answer verification: solve each question yourself to verify the answers.

Omar would browse the collection without changing it, write ten questions, and work out each answer himself.